Handing work from one agent run to the next by leaving it in a sandbox directory does not work in Claude Managed Agents (beta). Filesystem state stays with the session that produced it, since each session gets its own isolated sandbox instance. What several sessions can have in common is the environment, the reusable sandbox configuration that they reference by ID. Sharing it gives them the same configuration, not the same files.